Show notes drafted from a transcript, a summary of what was said, and a search for recordings stored in a Descript drive are three things a podcaster or video maker can ask for from Claude. They are provided by the Descript plugin, which appears in the Claude marketplace as an editor for videos and podcasts that is directed from Claude.